The agent behind a price-comparison service is supposed to read product pages from several retailers. Its developer locked down the environment's network access so that shell commands could reach only a short list of hosts. Now the agent can't fetch the retailers' pages either, even though the web tool settings permit those sites.

The cause is a rule in Claude Managed Agents (beta). When an environment uses `limited` networking, its `allowed_hosts` list also applies to the `web_search` and `web_fetch` tools. The `allowed_domains` and `blocked_domains` fields on the agent toolset's `configs` entry are therefore only one of the places that decide what these tools can reach.

To fix the service, the developer checks both places. The retailers must be permitted by the toolset's domain settings, and their hosts must be added to the environment's `allowed_hosts`.